**I've spent years building Excel models and I'm wary of any tool touching my formulas. What does Claude for Microsoft 365 do in a workbook, and does it forget everything when I switch to writing the memo?**

Anthropic's guide "The AI investment firm" says Claude for Microsoft 365 builds and edits models while keeping formula relationships intact. It cites the cells behind its answers and traces errors to their root cause. The product works inside Excel, PowerPoint, and Word, and according to the guide, Claude keeps the context when an analyst moves from the model to a memo or a deck.